# The zoom-meeting-sdk-web skill and the SDK it covers

The GitHub repository anthropics/knowledge-work-plugins contains a partner-built Zoom plugin for Claude, and one of that plugin's skills is named `zoom-meeting-sdk-web`. Its file is `partner-built/zoom-plugin/skills/meeting-sdk/web/SKILL.md`. The subject of the skill is the Zoom Meeting SDK for Web, which developers use to embed Zoom meeting capabilities into web applications.

According to the skill, the SDK can be integrated in two ways. **Client View** takes the full page and shows the familiar Zoom interface. **Component View** is an embeddable interface whose API is built on Promises.

The skill also covers SharedArrayBuffer setup. It names three meeting features that require SharedArrayBuffer: HD video, gallery view and virtual backgrounds. When HD video does not work, its advice is to enable the SharedArrayBuffer headers.

The front matter of the file, the metadata block at its top, marks the skill `user-invocable: false` and lists ten trigger phrases:

```yaml
user-invocable: false
triggers:
  - "embed meeting web"
  - "meeting in react"
  - "meeting in nextjs"
  - "meeting in vue"
  - "meeting in angular"
  - "component view"
  - "client view"
  - "web meeting sdk"
  - "javascript meeting"
  - "sharedarraybuffer"
```

These phrases follow the skill's content closely. Four of them refer to web frameworks (React, Next.js, Vue and Angular), two are the names of the integration options, one is the SharedArrayBuffer topic, and the other three are general descriptions of embedding a meeting on the web.